Terminology and Language, a dimension of the `brand-review` skill in Anthropic's Marketing plugin, examines word choice when brand guidelines are configured. It poses four questions. Are preferred brand terms used correctly? Do any "avoid" terms or phrases appear? Is the level of jargon appropriate for the target audience? Are product names, feature names and branded terms used correctly, including their capitalization and formatting?